A data scientist has linked his Synapse.org account to Claude, signed in to Claude Code with the same Claude account and restarted it. Before asking about any datasets, he wants proof that the link carried over to his terminal.

Claude Code has a command for this check:

```
/mcp
```

In the list that appears, the Synapse.org connector should be in the claude.ai section. It may not be visible at first. In that case he selects Show unused connectors, found at the end of the claude.ai section. The check assumes the earlier steps are done: Synapse.org connected in Claude, Claude Code signed in to that same account (`/login` switches accounts), and Claude Code restarted.